**Claude Science plugin updates that add a site**

A Claude Science plugin update that adds a site still goes through, but the new site waits until it is allowed. Anything that uses the site may not work in the meantime. The wait applies to code running in the cloud. Code on a server, lab machine, or cluster that you connect may reach the site before it is allowed, for example over SSH or with the sandbox off. Cloud code may also reach it early if your network settings already name that site.